**Runbook: a reply seems to come from a different model than the agent names**

*Applies to:* self-hosted Claude Managed Agents servers whose `inference.provider` is `anthropic`.

*Background.* A safety classifier can decline a request. On the `anthropic` provider, the server by default asks for server-side fallback, which lets another Claude model answer the declined request. Agents that pin an inference region are the exception: the server doesn't request fallback for them. The choice of fallback model belongs to Anthropic, and the model may be less capable than the one in the agent's definition.

*Step 1: skip the events.* A fallback is not reported by any event, so their silence proves nothing.

*Step 2: retrieve the session.* Compare the model ID shown there with the agent's own. When a fallback model produced the latest reply, the session displays the fallback model's ID instead. This signal concerns the latest reply, so check while the suspect reply is still the newest one.

*Step 3: decide which outcome you want for declined requests.*

- Keep the default if an answer from a possibly less capable Claude model is acceptable.
- Set `inference.model_fallback` to `false`, and apply the change, if only the models that your agents name may answer. From then on, a declined request finishes the turn with a refusal.

*Step 4: record the setting for future migrations.* No provider other than `anthropic` accepts `inference.model_fallback`, so delete it before switching.

*If the server isn't on `anthropic`:* fallback is not the explanation. With `bedrock`, `vertex`, `foundry` and `gateway`, a declined request always ends the turn with a refusal.